Getting from a media file to saved transcript JSON through Zoom begins with authentication: the developer obtains Build-platform credentials and generates a JWT using HS256. A processing mode is picked next, fast or batch, and the transcription request is sent. Batch jobs are then tracked either by polling job and file status or by receiving webhook notifications. Last, the transcript JSON is persisted and post-processed. The Zoom plugin's `scribe` skill for Claude gives this sequence as the core workflow of Zoom AI Services Scribe.